Three inputs must be in hand before a policy redraft can be written in Anthropic's regulatory-legal plugin: the gap to be closed, the text of the current approved policy, and the text of the rule. Claude is told to ask for a missing one rather than infer it. Ahead of that gathering, it loads the policy library index and practice profile from `~/.claude/plugins/config/claude-for-legal/regulatory-legal/CLAUDE.md`. These opening steps come from the `/policy-redraft` skill in the anthropics/claude-for-legal repository.